**I've been poking around the Zoom plugin in anthropics/knowledge-work-plugins. My impression is that its Android crawl picked up way more API reference pages than docs pages. Am I right?**

Yes. The plugin's Android Reference Map for the Zoom Meeting SDK includes a "Crawl Coverage Snapshot", a count of the pages that were captured. It records `70` docs pages and `1003` API reference pages, so the API reference side is more than fourteen times the size of the docs side. Both figures describe what had been captured at the time of the snapshot. The Zoom plugin itself is a partner-built Claude plugin for planning, building and debugging Zoom integrations.